Yesterday Hugo added a second workspace for a client's wine-pairing app by running `ant auth login --profile other-ws`. This morning, ordinary commands for his main project all land in the client's workspace.

This is how the `ant` CLI behaves: a sign-in that names a profile makes that profile the active one, and any command that names no profile uses the active profile. A profile is the named slot holding a sign-in along with its organization and workspace. Since `other-ws` became active when he signed in, he switches back to his day-to-day profile, which is `default`, and checks the result:

```bash
ant profile activate default
ant auth status
```

The output of `ant auth status` confirms which profile and workspace are active. He reads the `Active profile` line and the `(active)` row under Workspace.